**Explanation first, verdict second: the judge's reply in the Claude Cookbook RAG guide**

When the Claude Cookbook guide on retrieval augmented generation (RAG) has Claude Sonnet 5.5 grade an answer, it asks for the written explanation ahead of the true/false verdict, with both wrapped in XML. The request appears at the end of the LLM-as-judge prompt in the Python function `evaluate_end_to_end`, introduced by the words "Respond in the following XML format". The explanation goes in `<explanation>`, the verdict goes in `<is_correct>`, and both are nested in `<content>` within `<evaluation>`:

```xml
<evaluation><content><explanation>Your explanation here</explanation><is_correct>true/false</is_correct></content></evaluation>
```